`_meta` is the object inside `params` that accompanies every Model Context Protocol (MCP) request in protocol version `2026-07-28`. It carries `io.modelcontextprotocol/protocolVersion`, the version that the client speaks, and `io.modelcontextprotocol/clientCapabilities`, the features that the client supports. Clients should also identify themselves there with `io.modelcontextprotocol/clientInfo`, which holds a `name` and a `version`, unless they are configured not to.

```json
{
  "params": {
    "_meta": {
      "io.modelcontextprotocol/protocolVersion": "2026-07-28",
      "io.modelcontextprotocol/clientInfo": {
        "name": "example-client",
        "version": "1.0.0"
      },
      "io.modelcontextprotocol/clientCapabilities": {
        "elicitation": {}
      }
    }
  }
}
```